Monique Baptiste administers software for a public health lab. Her director wants a notice shown to everyone in Claude Desktop and asks why one chemist sees a different list of models than a colleague does. Monique's first idea was to visit each desk.

She can stay at her own, because Claude Desktop downloads each user's configuration from Claude for Government, and administrators manage it in the Claude for Government portal. That configuration covers:

- product availability
- tools, connectors, and plugins
- network and folder limits
- a banner message
- telemetry, update, and restart settings

The notice is a banner message, set in the portal. The model list has a different origin: the models a person can pick come from that user's seat tier, so Monique compares the seat tiers of the two chemists.